**`CallWithBearerToken` always travels with route-mapped actions**

`aws-external-anthropic:CallWithBearerToken` permits a principal to authenticate to Claude Platform on AWS with an API key, also called a bearer token, in place of AWS SigV4. It sits at the authentication layer and maps to no route, so it authorizes no API operation by itself. A key holder who should send messages is granted this pair:

```text
aws-external-anthropic:CallWithBearerToken
aws-external-anthropic:CreateInference
```

The second action is the one that authorizes `POST /v1/messages`.